# Decision Guide: What to Put in an MCP Progress Notification

A server on the Model Context Protocol (MCP), specification version 2026-07-28, reports on a long-running request with the method `notifications/progress`. The `params` always hold the original `progressToken`, which is the identifier the client sent with its request, and the `progress` value reached so far. Two more fields, `total` and `message`, are optional. The questions below settle how to fill them.

**Do you know how much work there is?** If so, `total` gives the client something to measure `progress` against, such as 50 out of 100. If the amount is unknown, the server MAY leave `total` out:

```json
{
  "jsonrpc": "2.0",
  "method": "notifications/progress",
  "params": {
    "progressToken": "abc123",
    "progress": 50
  }
}
```

**Do whole numbers or fractions fit better?** Either works, because `progress` and `total` MAY be floating point. A sequence of 0.2, 0.6 and 1.0 with a `total` of 1.0 is as valid as counting up to 100.

**Has the number gone up since the last notification?** It has to. `progress` MUST increase with each notification, whether or not a total is known, so a notification cannot repeat or lower the previous value.

**Is there something worth telling a person?** Use `message` for it. The field SHOULD contain relevant, human-readable progress information, for example `"Reticulating splines..."`. With nothing useful to say, the server can omit the field, as the JSON above does.